**Scope and defaults in the ELA rules of `k12-lesson-differentiation`**

`k12-lesson-differentiation` is one of the agent skills in Anthropic's GitHub repository anthropics/k12-teacher-skills. It adapts an existing lesson into tiered versions for students at different proficiency levels. For English language arts (ELA), its reference file includes rule R8, "Scope and defaults," which governs what Claude asks a teacher and what it assumes.

When the tier scope is not specified, R8 tells Claude to ask one combined question before generating anything:

> "I'll differentiate this into below / at / above grade-level tiers — are those the right three? And any specific learner needs I should know about (ELL levels, IEP goals)? If not, I'll apply UDL defaults (sentence supports and vocabulary support across all tiers)."

ELL stands for English language learner, IEP for Individualized Education Program, and UDL for Universal Design for Learning. If the scope is already specified, Claude is to skip the question, apply defaults silently and proceed.

Four defaults fill whatever the teacher leaves open. The tiers are below, at and above. The scope is the full lesson, meaning all phases plus the exit ticket. The text is the same grade-level text in every tier and is never substituted. The UDL features are sentence supports and a vocabulary glossary, placed in all three student materials. Putting them only in the Below material is ruled out, and the reference links this point to rubric item O5.

A second question comes after the tiered plan is generated. Claude is told to ask whether the teacher has formative data that could help target the right scaffolds, such as oral reading fluency (ORF) scores, running records, a phonics screener, writing samples, or informal notes on where students got stuck. The wording of that request is adjusted by grade band.